The BoldTrail plugin for Claude can start a phone call with a contact from the user's BoldTrail account. What happens next depends on the user's call settings: BoldTrail either connects the call or returns the contact's number. Calling is listed alongside texting and emailing as a way the plugin reaches a contact.